**A plain `break` that never leaves the loop**

The Go worker behind a construction-estimate app keeps listening after its Claude Managed Agents session has finished the estimate. Its author put a bare `break` in the idle case, which exits only the type switch. An earlier version had the opposite bug and quit on every idle event.

Both are solved by a label and a look at the stop reason, with `stream` from `client.Beta.Sessions.Events.StreamEvents`:

```go
tail:
for stream.Next() {
    event := stream.Current()
    switch event := event.AsAny().(type) {
    case anthropic.BetaManagedAgentsSessionStatusIdleEvent:
        if event.StopReason.Type != "requires_action" {
            break tail
        }
    }
}
```

An idle event whose `StopReason.Type` is `"requires_action"` means the session is waiting on you, so streaming continues. Each paused call gets answered at its own event, the one with evaluated permission `ask`. Any other stop reason leaves the outer loop through `break tail`.